**`NODE_TLS_REJECT_UNAUTHORIZED` and `NODE_EXTRA_CA_CERTS` for Claude for Government**

`NODE_TLS_REJECT_UNAUTHORIZED` must be `"1"` in the `env` block of Claude Code's managed settings for Claude for Government, a value that keeps certificate checking on. `NODE_EXTRA_CA_CERTS` is the path to the agency's certificate authority bundle when devices need one, as TLS inspection can require, and it is empty otherwise. Both variables are required. This excerpt suits devices that need no bundle:

```json
"NODE_TLS_REJECT_UNAUTHORIZED": "1",
"NODE_EXTRA_CA_CERTS": ""
```